One of two agents at a municipal recycling service works and the other can't get its model. The pickup-scheduling agent names `claude-sonnet-5`, the route-analysis agent names `claude-opus-5-6`, and the company relay serves both. The self-hosted Claude Managed Agents server uses the `gateway` provider, and its settings list only the first model.

Under that provider, `inference.gateway.model_map` pairs each model ID that an agent can name with the ID that the gateway expects. A model missing from the map is refused by the server. The route-analysis agent needs its own line:

```yaml
inference:
  gateway:
    model_map:
      claude-opus-5-6: "us.anthropic.claude-opus-5-6"
      claude-sonnet-5: "us.anthropic.claude-sonnet-5"
```

These values suit a `bedrock-invoke` gateway. Put quotes around every value in the map. When the format is `vertex-raw-predict`, colons aren't allowed in a value.